The supported model list for file mounting in Claude Managed Agents (beta) names the models that can be used when uploaded files are placed in a session's sandbox. It has 20 entries:

- Fable: `claude-fable-5-2`, `claude-fable-5-1`, `claude-fable-5`
- Mythos: `claude-mythos-5-2`, `claude-mythos-5-1`, `claude-mythos-5`, `claude-mythos-preview`
- Opus: `claude-opus-5-6`, `claude-opus-5-5`, `claude-opus-5`, `claude-opus-4-8`, `claude-opus-4-7`, `claude-opus-4-6`, `claude-opus-4-5-20251101`
- Sonnet: `claude-sonnet-5-6`, `claude-sonnet-5-5`, `claude-sonnet-5`, `claude-sonnet-4-6`
- Haiku: `claude-haiku-5-5`, `claude-haiku-4-5-20251001`